**A colleague suggested the AdWhispr plugin for Claude, but I'm new to paid ads. In what situations would I actually reach for it?**

The marketplace listing for AdWhispr Ads & Marketing Agent names the situations directly. On the monitoring side, it is meant for when you want to see how your campaigns are doing or find wasted spend. For day-to-day control, it covers pausing or resuming a campaign, changing a budget or targeting, and launching a new campaign. The listing also includes market questions: use the plugin when you ask who your competitors are and what ads are working.